On a new hire's first day at a game studio, Claude Desktop on his Windows PC can't reach the build server, although the same policy works for everyone else. Kwame, the studio's IT lead, suspects a bad registry value.

The studio uses a per-user OpenSSH client, a Claude Desktop 4.4212.0 or later option in which `sshClientPath` starts with `%LOCALAPPDATA%\` and names an SSH program in each user's profile. Kwame selects **View details** on the card "Ask your IT team to fix the configured SSH program". There is no `Claude needs:` line, so he reads the `ssh:` line. It shows a path without the `%LOCALAPPDATA%` variable, which means the user has no `.exe` file at that path.

The path is in the new hire's own profile, so Kwame installs the per-user Git for Windows there. A path in another account's folder would instead mean the policy tool expanded the variable.